Falling back from the newer Haiku model to the older one loses something that upgrading does not. If a fallback sends a conversation containing Claude Haiku 5.5 thinking blocks (the content blocks that carry reasoning) to Claude Haiku 4.5, the Messages API removes those blocks from the request and raises no error, since Claude Haiku 4.5 has no ability to read them. Going the other way, a conversation that begins on Claude Haiku 4.5 and continues on Claude Haiku 5.5 retains its reasoning. The direction of the model switch decides the outcome.